A genealogy app hands an agent a family's `tree.json` and asks it to merge duplicate ancestors. The developer's instructions say "update the file," and to be safe he also uploads a backup copy each time in case the agent damages the data.

In Claude Managed Agents (beta, header `managed-agents-2026-04-01`), the backup guards against something the agent cannot do, and the instruction asks for something it cannot do either. Files mounted in the sandbox, the session's working environment, are read-only copies. The agent can read `tree.json` but cannot modify the original upload.

A modified version has to be written to a new path within the sandbox. He rewrites the instruction: read `/mnt/session/uploads/tree.json` and save the merged result as `/mnt/session/outputs/tree_merged.json`. The outputs directory is a useful destination because files written there become available through the Files API, scoped to that session.